Testing a commerce agent's memory takes three checks: whether a memory was extracted, whether it was retrieved, and whether it changed the answer. Those tests sit in the same group as cases where the user refers to something on screen, where a constraint from an earlier turn still applies, or where a write modifies a cart that already exists. Ali Shazal and Matthew Koen call this group context-dependent requests in Anthropic's "A guide to the anatomy of effective commerce agents," published September 2, 2026.